Validate first and post second: a Python callback handler for Linked billing (beta, Claude Platform) follows that order.

```python
if not secrets.compare_digest(params.get("state", "").encode(), state.encode()):
    raise ValueError("state does not match")
if params.get("iss") != "https://identity.anthropic.com/users":
    raise ValueError("iss does not match")
if "error" in params:
    raise PermissionError(params["error"])
```

After these checks, it sends JSON with `code`, `code_verifier`, `redirect_uri`, `client_id`, `client_assertion`, `grant_type` set to `"authorization_code"`, and `client_assertion_type` set to `"urn:ietf:params:oauth:client-assertion-type:jwt-bearer"`. That POST, made with `httpx2` (included with the Anthropic SDK), is the code exchange, and its destination is `https://auth.claude.com/v1/oauth/token`.